**My understanding is that the airline lookup in Amadeus Travel Builder accepts ICAO codes as well as IATA ones, and that I can resolve several at once. Correct?**

Yes on both points. The component in question is `airline-code-lookup`, part of the Amadeus Travel Builder plugin for Claude. It is for writing application code that calls the Amadeus Travel Builder APIs to resolve airline codes, in either the IATA or the ICAO form, to airline business names and common names. The plugin's marketplace listing states that codes can be resolved one at a time or in batches, so an app holding a list of airline codes can use the batch form to get the names.